A museum audio-guide team wants brief answers to visitor questions such as "who painted this?" and is testing Claude Mythos Preview. Their request template tells the model to skip reasoning and go straight to the reply. Not one test call succeeds.

Claude Mythos Preview always thinks, so there is no off switch to reach. When the Claude API receives `"thinking": {"type": "disabled"}` for this model, it returns a 400 `invalid_request_error`.

The team should drop `thinking` from the request altogether and lower the effort level, which is set in `output_config.effort`. The relevant part of the request then looks like this, with no `thinking` key:

```json
{
  "output_config": {"effort": "low"}
}
```

With `thinking` unspecified, Claude Mythos Preview defaults to adaptive mode. Swapping in `"between_tools"` does not help, because only Claude Sonnet 5.5 accepts that value.